**Questions about a missing Skilljar import banner in Claude Academy**

*I took courses on anthropic.skilljar.com, Anthropic's old course site. Where is the import supposed to be?*

In Claude Academy it appears as a banner on Your learning that reads "Import your Skilljar progress", and as the same option in Settings. You need to be signed in with a Claude account whose email is the one you used on the old site.

*I see it in neither place. Why?*

Academy shows the banner only when there is course activity under your Claude account's email. Timing can be the cause, because activity on the old site can take up to two days to show up.

*Two days have passed and my emails match. What now?*

If the option is still absent from both Your learning and Settings, contact support through the support messenger in the corner of the page.

*The banner was there once and has gone.*

If you already ran the import, the banner doesn't come back. Your imported courses are on Your learning.

*My Skilljar email isn't my Claude account email. Can the history be moved across?*

No. The import works only when the two addresses match, and history can't be merged across emails. Two routes remain open. One is to create a free Claude account with the Skilljar email and run the import from that account. The other is to pass the course quizzes in Claude Academy and earn the completion badges again.